**The Gate expense approver: sample data and tools**

Claude Managed Agents is Anthropic's hosted runtime for stateful, tool-using agents. A developer defines an agent and a sandboxed environment once, then runs them in sessions that keep files, tool state and conversation across turns. Tutorials for it live in the `managed_agents` directory of Anthropic's claude-cookbooks repository on GitHub, and one of them uses an example titled "Gate, expense approver".

The sample data for that example sits in `managed_agents/example_data/gate`. It has two parts: an expense policy in `policy.yaml`, and twelve receipts stored in `inbox/receipts.jsonl`. The script that uses both is `CMA_gate_human_in_the_loop.py`.

The agent's job is classification. It checks each receipt against the policy and has two custom tools for acting on its judgment. When the outcome is clear, whether an approval or a rejection, the agent uses `decide()`. When a receipt is ambiguous, it uses `escalate()`. The dividing line between the tools is therefore clarity, and a single tool handles both of the clear outcomes.

The receipts were designed so that every branch of the policy gets exercised. A handful should auto-approve cleanly. One has no receipt image in a case where the policy demands one. A couple fall in the manager-approval band, and two exceed the threshold. One is a travel charge, which always escalates whatever its amount. The remaining case carries a category that was made ambiguous on purpose.